**Q: Admin here. Devs keep adding their own permission rules in Claude Code. Can I limit those?**

Yes. Set the `allowManagedPermissionRulesOnly` key in Claude Code managed settings, the administrator-deployed tier that ranks above user and project settings. The key limits which permission rules from developers' settings apply.

It matters because Claude Code by default combines permission rules from every settings level, so the rules that developers write normally take effect alongside yours. `allowManagedPermissionRulesOnly` is one of the keys that only managed settings can set, which means it has to go into your managed deployment and not into a project's `.claude/settings.json` or a user's `~/.claude/settings.json`.